**Organization tie: bucket, name, KMS key, IAM roles**

The organization tie under Enterprise Frontier Safeguards (EFS, in beta) forms when an Admin API request attaching a customer-owned Amazon S3 bucket succeeds for the first time. It covers the bucket, the bucket's name, its KMS key, and its IAM roles, and it binds them to the organization that the key or token belongs to. Selecting the bucket for a workspace in the Claude Console also ties the bucket to the organization you're in. Treat the tie as permanent, and confirm first that this organization's workspaces are the ones that will use the bucket.